In a genealogy site's test script, a question goes to a family-tree research agent and the script then begins to watch for activity. The log always starts partway through, as if the opening moves of the session never happened.

The order of the two `ant` CLI commands is the cause. For a Managed Agents session, `ant beta:sessions:events stream` delivers only events emitted after the stream opens, so anything earlier is missed. The remedy is stream-before-send: open the stream, then send the kickoff, meaning the first user message.

```sh
exec {stream}< <(ant beta:sessions:events stream --session-id "$SID" --format jsonl)
sleep 1
ant beta:sessions:events send --session-id "$SID" \
  --event '{type: user.message, content: [{type: text, text: "Summarize X"}]}'
```

`$SID` holds the session ID. The one-second pause gives the stream a moment to connect. The full interactive loop built on this pattern needs `ant` 2.14.1 or later and `jq`.